Suppose a client reads the Rust file `file:///project/src/main.rs` from a Model Context Protocol (MCP) server running version 2026-07-28. The server can return the program as text labeled `text/x-rust`, mark the result `"complete"`, suggest one minute of caching, and keep that cache within a single authorization context:

```json
{"resultType": "complete", "contents": [{"uri": "file:///project/src/main.rs", "mimeType": "text/x-rust", "text": "fn main() {\n    println!(\"Hello world!\");\n}"}], "ttlMs": 60000, "cacheScope": "private"}
```

This object is a `ReadResourceResult`, the type returned for a `resources/read` request.